**Thinking-block prefix checks in an uncompacted conversation**

Prefix checks on thinking blocks rejected three edits in a conversation that had never been compacted, when `prefix_mismatch_behavior` was `"error"`. Adding a tool to `tools`, rewording the system prompt, and removing a text block from an earlier user turn each returned a 400 error. Anthropic ran the test on November 9, 2026, on Claude Opus 5.5 and Claude Fable 5.2 through the Messages API, with adaptive thinking, `high` effort, no caching, and `tool_choice` set to `none`. Each model had one such conversation.